**Q: I'm new to the Zoom Video SDK on Windows and the API looks huge. Do video, chat and screen sharing each need their own approach?**

Not according to the SDK Architecture Pattern guide in the partner-built Zoom plugin, part of Anthropic's knowledge-work-plugins repository. It sums up the SDK in three steps: "Get singleton → Implement delegate → Subscribe & use." You fetch the one object responsible for a feature, such as `sdk->getChatHelper()`. You implement `IZoomVideoSDKDelegate`, the class whose callbacks receive events. Then you call methods and handle the events that come back. The guide says this works for every feature and applies it to video, chat, screen share and the command channel, among others.